**A sign-in link that can only be declined**

Testers of Rafael's server report that Claude Code offers them no way to open his sign-in link; declining is the only choice. The link is about 5,000 characters long and packed with percent-escapes.

Rafael's server uses URL-mode elicitation, in which a Model Context Protocol (MCP) server has Claude Code ask whether to open a link in the browser. Claude Code passes the URL as a command-line argument to the system's URL handler and caps that argument's length. If the URL is over the cap once escaped, the user can only decline.

Each character that needs escaping, such as `%` or `&`, counts four times: itself plus three escape characters. A URL with none reaches the cap at about 8,000 characters, and one where every third character is `%` reaches it at roughly 4,000. Rafael needs a shorter URL or fewer such characters.